**What does each Haiku sub-agent actually hand back in the Cookbook's Apple earnings example?**

I skimmed "Using Haiku as a sub-agent" in the Claude Cookbook. Is the extraction result JSON or free text?

**Answer:** It's a Markdown report. In that Python recipe, published March 13, 2024, one Claude Haiku 5.5 call (a "sub-agent", model `claude-haiku-5-5`) handles one Apple earnings PDF, which it receives as PNG page images. The sample reports use numbered headings:

1. Document Identification
2. Total Net Sales for the Quarter
3. Net Sales by Category
4. Net Sales by Reportable Segment
5. Key Contributors to Changes in Net Sales
6. Supplementary Context

The extraction prompt tells Haiku to use clear headings that match the sections it lists, and the sample output follows that structure.